Every Sunday night, a script at a crossword-generator startup rebuilt the agent's sandbox configuration from scratch, because the developer assumed old configurations expired. She also assumed she could later pull up "the April version" to explain an odd batch of puzzles. Both assumptions are wrong for Claude Managed Agents (beta).

The saved configuration is called an environment, and each agent run that uses it is a session. An environment persists until someone archives or deletes it, so the weekly rebuild is unnecessary. Environments are also not versioned: after an update, there is no version history to consult.

Since this team edits its environment often, it should keep its own record of the changes, such as a dated file in its repository. Comparing that record with a session's start date shows which configuration the session ran with.